**Filtering outbound traffic from jobs that call Claude**

To filter the network traffic leaving a GitHub Actions job, the anthropics/claude-code repository runs each job that calls Claude on a runner hosted by GitHub that performs this filtering. Coding agents editing the repository's workflows are told by its `CLAUDE.md` to leave such a job on that runner and not switch it to a different one. The runner's label is `ubuntu-24.04-firewall`, and it appears in the job definition as follows:

```yaml
runs-on: ubuntu-24.04-firewall
```